**I put `Bash(git * main)` in my Claude Code allow list so it can check out and merge main. The star only stands for the subcommand, right?**

No. In a Claude Code `Bash` allow rule, that `*` matches any text at all, and that includes options slipped in at that position. Whatever fits is approved with no prompt. Your rule would also approve this command:

```text
git -c core.fsmonitor=<script> diff main
```

Here `-c` makes git run a program that the command names. Git options such as `-c` and `--exec-path` can run arbitrary commands, so a rule that looks limited to the main branch approves far more. Spell out the exact command instead, for example `Bash(git checkout main)`, with a separate rule for each subcommand you want allowed.